**Debugging a `headersHelper` command in Claude Code**

A `headersHelper` is a command that can supply the `Authorization` header for a Model Context Protocol (MCP) server. To debug one whose credential the server rejects, run it by hand under Claude Code's conditions:

- Start it from the directory Claude Code runs it in.
- Set the environment variables Claude Code sets for it.
- For a server from a project `.mcp.json`, a plugin, or a project agent file, leave out the credential variables Claude Code removes.

Then check that it prints an `Authorization` value the server's endpoint accepts.